**Why Claude Code may rerun a blocked command without the sandbox**

When the Claude Code sandbox blocks a command, Claude has a way to try again outside it: the command is retried with a parameter named `dangerouslyDisableSandbox`. This retry path is open by default. The settings key that governs it is `sandbox.allowUnsandboxedCommands`, which takes `true` or `false` and is `true` when nobody has set it. A sandbox block is one example of when Claude might use the retry.